**Questions about `input_schema` in Claude tool use**

*What is `input_schema`?*
It is the part of a Claude tool specification that describes the tool function's parameters. It uses standard JSON Schema format, and for each argument it carries type information and a detailed description.

*Is the format something invented for AI tool calling?*
No. JSON Schema is a widely used data validation specification, in use for years and not specific to AI or to tool calling. The AI community took it up because it is a convenient means of describing function parameters and validating data.

*How does a schema mark an argument as required?*
The argument's name goes in the `"required"` list. For a `get_weather` tool, the `input_schema` is an object with a required string property named `location`. In Python, with the argument's description omitted for brevity:

```python
{
    "type": "object",
    "properties": {
        "location": {"type": "string"}
    },
    "required": ["location"]
}
```

*What does a tool with no required arguments look like?*
Its `"required"` list is empty. The `input_schema` of a `get_current_datetime` tool has a single argument, `date_format`, with a default value:

```python
{
    "type": "object",
    "properties": {
        "date_format": {
            "type": "string",
            "description": "A string specifying the format of the returned datetime. Uses Python's strftime format codes.",
            "default": "%Y-%m-%d %H:%M:%S"
        }
    },
    "required": []
}
```

Here `"required": []` means that no argument is required, and `"default"` records the value `"%Y-%m-%d %H:%M:%S"` for `date_format`. The weather tool, by contrast, lists `location` as an argument that has to be provided.